**Choosing a way to distribute plugins and skills on 3P**

The hosting an organization has available determines how it gets plugins and skills to users of Claude Desktop on third-party (3P). With a git server, or a file host reachable over HTTPS, the administrator sets up a plugin marketplace there. Without either one, plugins can still reach users: the administrator places them in a directory on every device, the method called deploying plugins from a directory.